The setup component is the part of the MCP tunnel Helm chart (Claude Platform, research preview) that provisions credentials when programmatic access is used. It exchanges the cluster's projected ServiceAccount token through your Workload Identity Federation rule and then fetches the tunnel token. It also generates a certificate authority (CA) and a server certificate, registers the CA with Anthropic, and saves all of it in a Kubernetes Secret. From then on, a daily CronJob renews the server certificate as needed, so the operator handles no secrets by hand.